A site-reliability engineer at a ticketing company maintains shell scripts and would rather not write a Python program just to learn how large `CLAUDE.md` is for Claude. One command that prints the number would suit her workflow.

The `ant` CLI, a command-line tool for the Claude API, can count a file's tokens directly:

```sh
ant messages count-tokens --model claude-opus-5-6 \
  --message '{role: user, content: "@./CLAUDE.md"}' \
  --transform input_tokens -r
```

The `--message` flag describes a user message whose content references the file as `@./CLAUDE.md`, so the text need not be pasted into the command. The field named after `--transform` is `input_tokens`, where the count is held. The `--model` flag deserves care, because token counts are model-specific: it should name the model that will run inference on the text, here `claude-opus-5-6`.